**Q: I bought Claude Pro inside the app on my Android phone. A friend says I have to log in on a computer to cancel it. Is that true?**

No, you cancel from the platform where you signed up. A Pro, Max, or Ultra plan bought through Claude for Android has its subscription and payment handled directly on your Android device. In Claude for Android:

1. Open the side menu.
2. Tap the gear (or your initials or photo) at the bottom.
3. Tap "Billing."
4. Tap "Manage subscriptions" and follow the prompts in Google Play to cancel.

To avoid a charge for the next billing period, cancel at least 24 hours before your next billing date.